`citations` is an optional parameter of the Claude API's web fetch tool. Setting `"citations": {"enabled": true}` allows Claude to cite specific passages from the documents it fetches. Citations are disabled by default for web fetch, which differs from the web search tool, where they are always enabled.

```json
{
  "type": "web_fetch_20250910",
  "name": "web_fetch",
  "citations": {
    "enabled": true
  }
}
```